Turning a URL origin off entirely is possible for all three origins recognized by Claude Platform's web fetch tool: set that origin's key to `{"type": "none"}`. Picking individual tools is a narrower capability. Filters of type `"only"` or `"except"` work on `client_tool_results` and `server_tool_results`, while `user_input`, which covers user messages, accepts nothing beyond `"all"` and `"none"`. These three keys belong to the tool's optional `url_sources` parameter.